`downloads.claude.ai` serves the two programs that an administrator preinstalls on Linux hosts for Claude Desktop SSH remote sessions: the remote server and Claude Code. The download is done on a Linux machine that can reach that address and has four tools: `curl`, `gpg`, `zstd` and `jq`. The SSH hosts themselves don't need to reach `downloads.claude.ai`, because the files are copied to them afterward. Claude Desktop runs the preinstalled copies when the `sshHostProgramsPreinstalled` key is `true`, which requires Claude Desktop 6.6395.0 or later (6.6395.1 or later on a Mac).